**Fields of `BetaUserProfileEnrollmentURL`**

`BetaUserProfileEnrollmentURL`, the object that the beta endpoint `POST /v1/user_profiles/{user_profile_id}/enrollment_url` returns, has three fields:

- `type`: the object type, which is always `"enrollment_url"`.
- `url`: a string with the enrollment URL to send to the end user.
- `expires_at`: a string giving the time when that URL expires.

The link in `url` sends a user profile's end customer to the Verification Portal from Claude Platform on AWS. The Claude API uses an action URL instead.